# Decision guide: subagents, dynamic workflow or advisor in Claude Managed Agents

In Claude Managed Agents (beta), the agent that a session runs can pass work to subagents, write a dynamic workflow, or do the job itself while consulting an advisor model. With subagents it assigns each task directly and reads what comes back. A dynamic workflow is a program, written by the agent, that runs many agents in the background and merges their results. Three questions help pick among them.

**Does the job have many pieces, run in parallel, or take long enough that it should finish sooner?** Use dynamic workflows. They suit most work that needs more than one agent. Audits, migrations, deep research and cross-checking are typical cases.

**Will the agent need to go back to a helper after reading its report?** Use subagents. They are also the choice when the agent needs specialists that you list, each with its own system prompt and tools.

**Should a single agent do the work, with another model's judgment at key moments?** Give the session an advisor. The primary thread, which is the session's main thread, consults the advisor model in the middle of a turn, for example to plan an approach or to run a final review, and then carries on with the task. No other thread can consult the advisor, and each consultation is billed at the advisor model's rates.

| Situation | Approach |
| --- | --- |
| Migrating many files | Dynamic workflow |
| Asking a specialist to revise its findings | Subagents |
| Getting a plan checked before one agent builds it | Advisor |

The options can be combined when the agent's `multiagent` block has the `multiagent_20261001` type. Amazon Bedrock offers neither that type nor advisor models.